**Q: I've worked with plenty of read/write scope pairs. Does Zoom's outbound campaign write scope cover editing and deleting campaigns too, like I'd expect?**

It doesn't. Zoom Contact Center outbound campaigns use four separate classic OAuth scopes, as listed in the Zoom plugin for Claude's scopes reference:

- `contact_center_outbound_campaign:read:admin` covers listing campaigns and getting a campaign.
- `contact_center_outbound_campaign:write:admin` covers creating a campaign and updating a campaign's status.
- `contact_center_outbound_campaign:update:admin` covers updating a campaign.
- `contact_center_outbound_campaign:delete:admin` covers deleting a campaign.

Note the split between the two kinds of update: Update an outbound campaign status belongs to the write scope, while Update an outbound campaign belongs to the update scope.